Sensitivity label blocking in Claude for Excel, PowerPoint, Word, and Outlook checks for Microsoft Purview labels that an organization has blocked, but several kinds of attachments and files get no label check of their own: images, text files, archives, attached emails, and cloud links. Attached PDF files and Office files in current formats are checked. The feature is available on Enterprise plans and takes effect for members who sign in with an account in their Claude organization.